**Need a skeleton: Python, streaming, automatic summarization on, Claude Opus 5.6.**

Threshold compaction is in beta, so open the stream with `client.beta.messages.stream`, pass the `compact-2026-01-12` beta and add a `compact_20260112` edit. Branch first on `event.type`. A `content_block_start` event identifies the block through `event.content_block.type`, either `"compaction"` (the summary) or `"text"`. A `content_block_delta` event identifies its payload through `event.delta.type`, either `"compaction_delta"` or `"text_delta"`.

```python
client = anthropic.Anthropic()
messages = [{"role": "user", "content": "Draft a migration plan"}]

with client.beta.messages.stream(
    betas=["compact-2026-01-12"],
    model="claude-opus-5-6",
    max_tokens=16000,
    messages=messages,
    context_management={"edits": [{"type": "compact_20260112"}]},
) as stream:
    for event in stream:
        if event.type == "content_block_start":
            print("block opened:", event.content_block.type)
        elif event.type == "content_block_delta":
            if event.delta.type == "compaction_delta":
                print("summary received")
            elif event.delta.type == "text_delta":
                print(event.delta.text, end="", flush=True)
```